Claude Home Screen widgets are built by Claude, and according to Anthropic's December 14, 2026 beta announcement they can also use Claude themselves. The example Anthropic gave is a widget that uses Claude to pull out what the user needs to know for a meeting. Requests that a widget makes to Claude count toward the usage limits of the user's plan.